# Reading the Terraform plan when you leave an EFS bucket on Google Cloud

Customer-owned storage for Enterprise Frontier Safeguards (EFS, in beta) is built from a Terraform setup file that you apply in your own Google Cloud account. Terraform returns in the last of three ordered steps for leaving the bucket. By then, every workspace is off the bucket and you have confirmed that no new objects arrive. In step three you stop pipelines from applying the file, wait for the Anthropic account team to confirm that Anthropic has stopped using the bucket, and remove only Anthropic's grants. A different order can lose data.

**The command.** Run `terraform destroy` with five `-target` flags:

- `google_storage_bucket_iam_member.object`
- `google_storage_bucket_iam_member.list`
- `google_storage_bucket_iam_member.bucket`
- `google_storage_bucket_iam_member.review_object`
- `google_storage_bucket_iam_member.review_bucket`

Add a `-var` for each of `project_id`, `project_number`, `organization_id`, `bucket_name` and `region`, copied from your most recent apply, for example `-var "region=us-east5"`.

**The plan.** Compare it against this table before approving:

| Plan line | Required result |
| --- | --- |
| Add | Nothing |
| Change | Nothing |
| Destroy | Only `google_storage_bucket_iam_member` resources |

**The file.** Store the setup file alongside its state, and leave it there when tidying a repository. When the file is absent, Terraform's plan is to destroy everything still recorded in the state, and `prevent_destroy` no longer blocks that plan.